It is a mistake to read "eligible for zero data retention" as covering every model that might be consulted for guidance mid-generation. Pick Claude Opus 5.6 for that consulting role and the 30-day data retention requirement of Covered Models comes with it, since Opus 5.6 belongs to that group. Organizations qualified to use Covered Models with zero data retention are excepted. So two checks are needed: the feature's status and the advising model's status. The feature in question, eligible but subject to this restriction, is the advisor tool (beta).